`allowed_domains` and `blocked_domains` need no renaming when a domain list for Claude's web tools is copied from the Messages API into Claude Managed Agents. The fields still permit or block hosts for `web_search` and `web_fetch`. The contents may need editing, though: Managed Agents takes at most 64 domains per list, in ASCII only, with no paths in `web_fetch` domains. The destination is the agent toolset, the feature is Beta there, and the `managed-agents-2026-04-01` header is required.